# Troubleshooting: the agent is heading the wrong way during a Managed Agents outcome

**What you see.** A session in Claude Managed Agents is working on an outcome, meaning a described end result that a grader checks against your rubric. The `agent.*` events show work that you did not intend, and you want to step in before more iterations pass.

**Where to act.** Use the session event stream. It lets you send events, stream responses, and interrupt or redirect a session while it is running.

**If the goal is right but the approach is off,** send a `user.message` event to direct the agent's work as it progresses.

**If the goal itself is wrong,** send `user.interrupt`. Work on the current outcome pauses, and the `result` of the `span.outcome_evaluation_end` event is marked `interrupted`. Only one outcome is supported at a time, so wait for that event and then send a corrected `user.define_outcome`. When the interrupt arrives before any `outcome_evaluation_start` has fired, `outcome_evaluation_start_id` is an empty string.

**Does interrupting erase the abandoned attempt?** It does not. Sessions are stateful resources, outcome-oriented ones included, and a transcript stays in place until you delete it.

**One prerequisite to confirm.** Outcomes are in beta and depend on the beta header `managed-agents-2026-04-01`. Headers of this kind are how Claude Platform grants access to experimental features and new model capabilities ahead of their arrival in the standard API, so check that your integration uses this exact value.